**Q: We'd run the Claude for Manufacturing production report overnight with nobody watching. Am I right that it leaves our floor layout alone in that case? And where do the colours come from?**

You're right. Under the `daily-production-report` skill, an unattended run never sets up, edits or re-maps a floor layout, and it never draws a guess. If no layout is on file, the floor view shrinks to one line saying that none is on file and how to set one up. The colours follow the `OEE thresholds` line in the plant profile, OEE being overall equipment effectiveness. Until the plant confirms such a line, default thresholds are used, and the legend on the schematic says that they are defaults.